A marketing agency once set up a company-wide brand-voice skill in claude.ai. Now a developer bundles a skill with the same name into a larger campaign toolkit, uploads it without choosing a destination, and gets a conflict even though the toolkit's own name is new.

The error from the Plugins API, which is limited to Claude Enterprise organizations, is `409` `skill_name_taken`. `POST /v1/organizations/plugins` returns it when two conditions hold together: the plugin is headed for the library marketplace, and a skill inside it shares its name with an organization skill. The library marketplace is the default when `marketplace_id` is omitted, which is how his upload ended up there.

The clash concerns the skill, so he has two remedies. He can rename the skill in his plugin and upload again, or, if the older one is no longer wanted, remove the organization skill in claude.ai.